**Four mistaken assumptions about claude.ai project tags**

The project tag endpoints on Claude Platform are in beta (header `ce-project-tags-2026-10-09`). These assumptions lead to tags in the wrong place or to failed requests.

**"One Admin API key covers the whole company."** When Claude organizations are linked under a parent organization, every linked organization needs an Admin API key of its own for project tag requests.

**"The old ID still works, so it must point to the upgraded project."** After a classic project is upgraded to the new projects experience, the endpoints do accept both IDs, but the IDs refer to two projects. New work happens in the upgraded project, and tagging it requires the upgraded project's ID. A tag written with the classic ID after the upgrade stays with the classic project.

**"Upgrading moves all usage to the new project."** It does not move earlier conversations. Usage from chats and sessions that started before the upgrade is still counted under the classic project and the tags on it.

**"We switched off Require trusted devices, so nothing is protected now."** A protected project can be used only on a device that someone registered as trusted. While **Require trusted devices** is on (under **Remote sessions** on the **Capabilities** page of **Organization settings** in claude.ai), a private project created on a trusted device can start out protected, and it keeps that protection after the setting is turned off. Admin API requests for its tags return `404`, as they would for a deleted project, although its tags remain in place.